An engineering lead at a software startup wants to look over the company-wide Git connection settings in Claude, then check the API page. Faced with a redesigned admin menu, he assumes that anything technical lives under Products and comes up empty.

He should look under Organization. In the new Organization settings menu on Claude Team and Enterprise plans, the Organization section gathers pages that apply to the whole organization. It includes:

- Organization and access
- Data and privacy
- Capabilities
- API
- Git providers

Other organization-wide pages are in this section too, so the list is not complete. The lead selects the name Organization to show its pages, opens Git providers, and afterwards opens API from the same section. Because the menu shows people only the pages they had before, these appear for him if he already had access to them.